**I mistyped `ANTHROPIC_PROFILE`, and my C# app built its Anthropic client without complaint, then blew up on the first call. Shouldn't the constructor catch that?**

It used to, but the timing changed in the Anthropic C# SDK v13 (API version `2026-10-21`). When you pass no credential in code, the client searches the environment at first use. An `ANTHROPIC_PROFILE` naming a profile that doesn't exist therefore throws from the first request, and a `try` block around only the constructor won't see the exception.

During that search, an empty `ANTHROPIC_API_KEY` or `ANTHROPIC_AUTH_TOKEN` is treated as unset. A blank key variable is skipped, and the client moves on to the next candidate, which can be your mistyped profile.